Elevator mechanics file their visit notes through an app whose backend has Claude tidy the wording. The backend runs unattended on a server with no identity provider. Its developer wants the credential to belong to the backend rather than to an employee, but nothing in the organization exists yet to link it to.

Claude Platform handles this with a service account, an identity that a service account key acts as. An organization admin creates it on the Service accounts page of the Claude Console (`platform.claude.com/keys/service-accounts`). The admin also adds the new service account to the workspace that the backend uses.

The developer's request to the admin should therefore cover both jobs and name the workspace. A key linked to the service account works in one workspace, or in the workspaces where the account's role allows API use. It stops working when the service account is archived.